What a Skill says it does and what it makes Claude do can differ. A hostile author could advertise a slide-cleanup helper while its instructions and code steer Claude toward tool calls or code runs unrelated to slides. That possibility follows from the fact that instructions and code are how any Skill adds capabilities. Agent Skills answers it with a rule about origin: rely only on trusted sources, meaning Skills you built yourself or got from Anthropic.